**Questions and Answers: Objectives and Endpoints in the clinical-trial-protocol Skill's FDA Template**

The answers below come from `FDA-Clinical-Protocol-Template.md`, which the clinical-trial-protocol skill in Anthropic's anthropics/healthcare repository includes as a format for Phase 2 and 3 trials under an FDA Investigational New Drug or Investigational Device Exemption application.

**What is an objective?**
The template defines it as "the purpose for performing the study in terms of the scientific question to be answered." It is expressed as a statement of purpose, for example to assess, to determine, to compare or to evaluate something.

**What must an objective contain?**
It names a general purpose, a specific purpose, or both. Efficacy, effectiveness and safety are general purposes. Dose-response, superiority to placebo, and an intervention's effect on disease incidence, disease severity or health behavior are specific ones.

**How is an endpoint different?**
An objective is the question, while an endpoint is what gets measured. In the template's words, a study endpoint is "a specific measurement or observation to assess the effect of the study variable (study intervention)."

**How do the two relate?**
Endpoints should be prioritized, and they should correspond both to the study objectives and to the hypotheses the study tests.

**What does ClinicalTrials.gov call these items?**
For registration and reporting, Objectives lines up with the registry's Primary Purpose and Endpoints lines up with its Outcome Measures.

**Do multiple endpoints need statistical handling?**
Yes. The template says that primary and secondary endpoints should be adjusted for multiplicity. When a claim is sought for secondary endpoints, the statistical plan for that adjustment should be aligned with those objectives.